**Does your integration keep events, or only show today's results?**

A dashboard that does nothing but report current results from the Compliance API's Security posture endpoint has nothing to reconcile. The situation differs once attestation activities are stored in a SIEM (security information and event management) system, because that store can lack something the endpoint shows. Finding those gaps, and deciding which disagreements someone should examine, is the purpose of checking stored Security posture events against current results once a day.